**Substitute MCP servers in `claude plugin eval`**

Substitute servers are what Claude Code (v2.1.269 or later) registers by default under a plugin's MCP server names during `claude plugin eval`. On a substitute, any tool that has a mock file, a Markdown file holding its response, answers from that file and needs no `--allow-tools` grant. A tool lacking a mock file is unavailable to Claude. Substitutes are not a sandbox: the plugin itself still runs as you.